**Prompt leak protection for Claude: the trade-off**

Prompt leak protection, meaning measures that keep a Claude prompt's contents from being exposed, involves balancing two factors. One is the risk that the prompt leaks. The other is the degradation of model performance that can result from the complexity those measures add. The evaluation data in the Claude Cookbook guide "Retrieval augmented generation" (published July 2, 2024) identified this pair as the fundamental trade-off.